`claude.ai` and `api.anthropic.com` are always required in Anthropic API (1P) deployments of the Claude for M365 add-in, where users sign in with Claude accounts. `claude.ai` handles Anthropic OAuth sign-in and feature-flag evaluation. `api.anthropic.com` carries the Claude inference API, file uploads, code-execution containers, each user's list of MCP connectors, and diagnostic traces. Third-party platform (3P) deployments, which sign in with Microsoft Entra ID, always require `claude.ai/api/`, which evaluates feature flags without sign-in.